**No row matches my model when I look for a route to Claude Opus 5.6. Is skipping several generations even supported?**

There is a route, and it depends on the model family. For any Opus model released before Claude Opus 4.1, use the changes and checklist written for Claude Opus 4.1. Those include always-on thinking and the rejection of thinking budgets, sampling parameters and prefill on Claude Opus 5.6.

For a Sonnet model before Claude Sonnet 5, take two steps. Follow the Claude Sonnet migration guide first, and then continue to Claude Opus 5.6. The Sonnet starting points with their own Opus 5.6 checklists are Claude Sonnet 5, Claude Sonnet 5.5 and Claude Sonnet 5.6.